Using a Haiku model to give strategic guidance through the Claude API's advisor tool (beta) means choosing `claude-haiku-5-5`. Claude Haiku 5.5 can be the advisor when the executor, the model doing the work, is Claude Haiku 4.5, Sonnet 4.6, Opus 4.6, Sonnet 5 or Haiku 5.5. Claude Haiku 4.5 is missing from every advisor list, even its own, so it belongs only in the request's top-level `model` field as executor.